**When a routed Web Fetch stops**

Web Fetch, routed through your own MCP server with `replacesBuiltinTools` in Claude Desktop on third-party (3P), turns off in three situations. It is off while more than one `managedMcpServers` entry names `WebFetch` in `replacesBuiltinTools`, and while the value can't be read. It is also off for a user while the server's connector is switched off in that user's app. Separately, a fetch fails while the server isn't connected. In none of these cases does Web Fetch request the page directly.